One clarifying question is the allowance when a user's description of a planned practice is too vague to check against the privacy policy. Claude asks it, then moves on, rather than working through a long intake. The limit exists because the mode is meant to be quick, and it is set by the direct query mode of the policy-monitor skill in the privacy-legal plugin, GitHub repository anthropics/claude-for-legal.